Helen, chief of staff at a publishing house, has three kinds of people to set up in Claude Enterprise: two colleagues who will change settings, editors who simply use Claude, and a production team whose needs match neither description.

Claude Enterprise has three kinds of roles, a role being a set of permissions. Admin roles (Primary Owner, Owner and Admin) decide who can change settings, so they suit the two colleagues. The user role, called User, covers what members can do in Claude, including capabilities, model access and which tools Claude may use on their behalf, and it suits the editors. A custom role is a permission set the organization defines when the built-in roles don't fit, and it can carry admin or user permissions. Helen defines a custom role for the production team and attaches it to their group.